**No errors, no output, nothing. If `mcp-proxy` stays quiet after the test tool call, can I call my Claude Enterprise MCP tunnel healthy?**

Silence is a failing result here. A pass needs positive evidence: a `request completed` line from `mcp-proxy`, the tunnel stack's proxy, with the connector's hostname in `request_host` and `200` or `202` in `status`. A missing line for the call leads to the same next step as an unexpected status, which is to find where the request failed. On Docker Compose, make sure that you ran `docker compose logs --since 2m mcp-proxy | grep "request completed"` within 2 minutes of the call. When several hosts or clusters serve the tunnel, read the log on each of them too.